**Q: Is `base_url` usable with `platform = "bedrock"`? Same question for `api_key`.**

Neither is. On Claude Managed Agents on Amazon Bedrock, the Anthropic Terraform provider doesn't offer these five arguments:

- `api_key`
- `auth_token`
- `base_url`
- `organization_id`
- `profile`

Leave all five out of a Bedrock provider block. The block is built from `platform`, `aws_region` and `aws_account_id`, with an optional `workspace_id` for the Amazon Bedrock project. Credentials come from AWS: the provider signs requests using the default AWS credential provider chain, or the profile named in `aws_profile`. Note that `aws_profile` and `profile` are different arguments, and only the first applies here.